Priya maintains a small open-source mapping library. Over several months her merged pull requests have left a long list of local branches whose copies on the remote were deleted long ago, and a few of them still have extra checkout folders attached. She wants them all cleared at once.

The `clean_gone` command in the commit-commands plugin handles this. It lives in the GitHub repository anthropics/claude-plugins-official, in the file `plugins/commit-commands/commands/clean_gone.md`. Its job is to clean up every git branch marked as [gone], which is the status of a branch that has been deleted on the remote but still exists locally. The cleanup includes the worktrees associated with those branches, so Priya's extra checkout folders for [gone] branches are removed along with the branches themselves.